**Rust SDK: where's `update` on `client.organization().rate_limits()`?**

It has none. In the Anthropic Rust SDK, `client.organization().rate_limits()` has a single method, `list(RateLimitListParams)`. It calls `GET /v1/organizations/rate_limits` and, once awaited, returns `Page<OrganizationRateLimit>`.

The `update` method lives on a separate resource for workspace rate limits, `client.organization().workspaces().rate_limits()`. There, `list(RateLimitListParams)` calls `GET /v1/organizations/workspaces/{workspace_id}/rate_limits` and returns `Page<WorkspaceRateLimit>`, and `update(RateLimitUpdateParams)` calls `POST /v1/organizations/workspaces/{workspace_id}/rate_limits/{rate_limit_id}` and returns `WorkspaceRateLimit`.

```rust
// params: RateLimitListParams
// returns Page<OrganizationRateLimit>
client.organization().rate_limits().list(params).await

// update_params: RateLimitUpdateParams
// returns WorkspaceRateLimit
client.organization().workspaces().rate_limits().update(update_params).await
```

Organization limits can be read through this SDK resource, while workspace limits can be both read and changed.